Audible is a connector listed in the Claude marketplace, among the add-ons that can be added to Claude. Its listing describes it as a way to get audiobook recommendations and previews from Audible. A person using it can ask by genre, by mood, by topic or by "anything else that comes to mind," in the listing's words. An "Add to Claude" button on the listing page adds the connector.